**Which caption callback handles which event: a decision guide for the Zoom Windows Meeting SDK**

`IClosedCaptionControllerEvent` is the event interface for captions in the Zoom Meeting SDK for Windows. Several of its callbacks have similar names or an identical `bool bEnabled` parameter. The mapping below comes from the captions guide in the Zoom plugin for Claude.

**Is text arriving?**
- A manually typed caption goes to `onClosedCaptionMsgReceived(const zchar_t* ccMsg, unsigned int sender_id, time_t time)`.
- The original, untranslated message goes to `onOriginalLanguageMsgReceived`.
- A translated transcription message goes to `onLiveTranscriptionMsgInfoReceived`. Like the previous callback, it receives an `ILiveTranscriptionMessageInfo*`.

**Did a state change?**
- For live transcription status, use `onLiveTranscriptionStatus(SDKLiveTranscriptionStatus status)`.
- For the caption enable status, use `onCaptionStatusChanged(bool bEnabled)`.
- For manual caption status, use `onManualCaptionStatusChanged(bool bEnabled)`.
- For request status, use `onRequestLiveTranscriptionStatusChange(bool bEnabled)`.
- For the spoken language, use `onSpokenLanguageChanged(ILiveTranscriptionLanguage* spokenLanguage)`.

**Is someone asking for something?**
- When someone requests transcription, the host receives `onRequestForLiveTranscriptReceived(unsigned int requester_id, bool bAnonymous)`.
- When someone requests to start captions, `onStartCaptionsRequestReceived(ICCRequestHandler* handler)` is called.
- When a caption request is approved, `onStartCaptionsRequestApproved()` is called with no parameters.

**Has the user been given the typing role?** `onAssignedToSendCC(bool bAssigned)` reports an assignment to send closed captions.

Three callbacks share the `bool bEnabled` parameter yet track different things: caption enablement, manual caption status and request status.